**My understanding is that business-pulse reports every failed payment as a risk, however small. Correct?**

No. The business-pulse skill in Anthropic's small-business plugin flags failed or pending PayPal, Square or Stripe transactions when they are above the threshold kept in `reference/thresholds.md`, which is 200 in the business's currency. Pending transactions count as well as failed ones. The same risk scan covers email with a different test: Claude flags mail threads that are marked urgent, or that contain one of the words "escalation," "complaint," "cancel," or "refund."